**Q: I'm new to Claude Skills and I just kicked off the cookbook's three-document reporting example in Python. It's been a minute and it's still going. How long should I expect to wait?**

A minute is within the expected range. The Claude Cookbook notebook "Claude Skills for financial applications" (October 15, 2025) gives a total expected time of 2-3 minutes for its complete automated reporting pipeline, with the model set to `claude-sonnet-5-5`. That figure covers all three steps together: the Excel analysis from the `xlsx` Skill, then the PowerPoint summary from the `pptx` Skill, then the PDF documentation from the `pdf` Skill. The notebook prints a "Step 1/3", "Step 2/3" or "Step 3/3" message as each step begins, so you can see where the run is.